Joining a Zoom meeting from an Android Meeting SDK app takes the meeting's `meetingNumber` and password, and a flow in which the host starts the meeting may also need a credential called a ZAK. Beyond those, the app requires its Meeting SDK Client ID and Secret and a signature/JWT produced on the backend. This list of required credentials is the second check of the Meeting SDK Android 5-Minute Preflight Runbook in the Zoom plugin for Claude.